To see what each user did on one particular day, a developer working with Anthropic's beta organization analytics API needs activity data separated by user and scoped to that day. Such a list may span several pages, and the API handles this through cursor-based pagination, where a marker called a cursor tells the caller where to resume reading. The request that supplies this daily per-user activity is a GET:

```
GET /v1/organizations/analytics/users
```

In the Users part of the beta API reference, this operation is named List User Activity.